An MCP tool left on its default setting can stall an unattended cron job with no time limit. In Claude Managed Agents (beta), that default is `always_ask`, which pauses the call for approval, and `auto` with no determination pauses too. Since a scheduled run starts without any client connected, the answer has to come from a webhook handler for `session.status_idled`. Sessions with async tools need a second check, listing the events of `running` sessions, because the webhook might not fire for such a call.